# Questions and answers: MCP elicitation notifications in Claude Code

**What is being notified?** An MCP server can ask you for something during a session, through a form or a browser URL. Claude Code calls this an elicitation and reports it through the `Notification` hook event, whose matcher is the notification type.

**Which types exist?** There are four. `elicitation_dialog` means a server opened a form. `elicitation_url_dialog` means a server asked you to open a URL in the browser. `elicitation_response` means a response was sent back to the server. `elicitation_complete` means a server reported that a URL-mode elicitation is complete.

**Why did no hook run while I was typing?** The two dialog types wait until you haven't typed for about six seconds. Together with `permission_prompt` and `idle_prompt`, they follow the timing of desktop notifications, so a terminal session emits them only when you seem to be away.

**What if another dialog is already on screen?** The six seconds are counted from the moment the elicitation arrives, and permission requests are treated the same way. The notification can reach you while the request is still queued behind the open dialog.

**Do I need desktop notifications enabled?** No. `preferredNotifChannel` affects how you are alerted and not whether hooks run, even when set to `notifications_disabled`.

**How do I react to forms only?**

```json
{
  "hooks": {
    "Notification": [
      {
        "matcher": "elicitation_dialog",
        "hooks": [
          { "type": "command", "command": "/path/to/form-alert.sh" }
        ]
      }
    ]
  }
}
```

Removing the `matcher` line would run the script for all notification types.